**Why a single round of tool handling is not enough**

A program that answers Claude's tool calls once and then treats the next reply as final can stop too soon. Claude continues from the tool results it receives, and that continuation may contain fresh `tool_use` blocks. Manual handling on the Claude API is therefore a loop: execute the tools, return `tool_result` blocks, inspect the new response, and repeat for as long as its `stop_reason` equals `tool_use`.